`What skills are available?` is a question you can put to Claude in Claude Code to verify that a skill shows up. It is one of the first checks when Claude doesn't use a skill (a `SKILL.md` file of instructions) at the moment you expected. Two companion checks concern the skill's description. Confirm that the description contains keywords users would naturally say, and try wording your request again so that it follows the description more closely.